**The google-ads-creative-landing-pages skill only deals with landing pages, doesn't it? I'd need something else for the ads themselves.**

It covers the ads too. In the Google Ads Optimizer plugin by Automations.app, found in the Claude marketplace, google-ads-creative-landing-pages has three functions. It reviews ad relevance for Google Ads Search, it drafts concepts for responsive search ads, and it diagnoses post-click friction, meaning friction that arises after someone clicks an ad. Two of the three functions concern the ads themselves, so the same skill handles both the creative side and what happens after the click.